**Making Claude Console the sign-in for Claude Desktop**

To have everyone sign in to Claude Desktop through Claude Console, move the app to a third-party (3P) deployment using its device policy, delivered as a machine profile on macOS or under `HKLM` on Windows. There is no need to remove `"console"` from `forceLoginMethod` in Claude Code's managed settings. From v4.16336.0 onward, give `inferenceProvider` the value `anthropic` and `deploymentMode` the value `3p`. Older versions disregard `deploymentMode`, so a fleet that still includes one also needs `disableDeploymentModeChooser` set to `true`.